**A trust question in the middle of a demo**

Tomás gives Claude Code workshops from a Windows laptop. At a rehearsal after updating, his prepared demonstration opened by asking whether he trusted the project folder, and his background sessions asked the same thing.

Claude Code 2.1.341 (December 9, 2026) changed demo mode (`IS_DEMO`) and background sessions to ask for folder trust. To skip the question, set this value to `true` in `~/.claude.json`, with the folder's path in place of `<path>`:

```
projects["<path>"].hasTrustDialogAccepted
```

Windows paths must be written with `/`. For a folder at `C:\work\demo`, Tomás sets `projects["C:/work/demo"].hasTrustDialogAccepted` to `true`, and the prompt is skipped for that folder.